At one private company, the general counsel has recorded that some decisions must be taken with the directors convened, not by circulating a document for signature. A colleague who does not know this asks Claude for paperwork on one of those decisions.

The written-consent skill in the corporate-legal plugin of Anthropic's claude-for-legal repository checks for this during intake. A written consent is an approval signed in lieu of a meeting, and the practice profile records its scope and any limits under `## Board & Secretary` in this file:

```
~/.claude/plugins/config/claude-for-legal/corporate-legal/CLAUDE.md
```

In Step 1, while asking whether the full board or a specific committee will sign, Claude is told to "flag it now" if the written-consent scope says certain actions require a meeting rather than consent. The colleague therefore learns of the limit at intake, ahead of the precedent search and drafting steps.